Consider a Ruby weather assistant that should print Claude's first response before deciding what to ask next. The beta tool runner in the Claude API's Ruby SDK supports this through `next_message`. When that call returns, the runner has already appended the assistant message and the tool result for the turn. An extra question can then go in with `feed_messages`, which leaves the runner in charge of history when called between steps, and settings change in place through `runner.params.update(...)`.

```ruby
runner = client.beta.messages.tool_runner(
  model: Anthropic::Model::CLAUDE_OPUS_5_6,
  max_tokens: 1024,
  max_iterations: 10,
  tools: [GetWeather.new],
  messages: [{role: "user", content: "What's the weather in San Francisco?"}]
)

message = runner.next_message
puts message.content
runner.feed_messages({role: "user", content: "Also check Boston."})
```